Handover notes at an event-staffing company describe how to issue credentials for the internal tools that talk to its Claude Enterprise organization. They end with "click Create, then copy the secret." A developer updating the notes sees that the next tool's scope list includes `delete:compliance_user_data`, and for that key the notes are one step short.

The credential is an Enterprise Admin API key, made in the **Keys** section of **API** under **Organization settings** in claude.ai. The usual flow is **Create key**, a name, the scopes, and **Create**. When the key has the `delete:compliance_user_data` scope, claude.ai requires one more click after **Create**: **Confirm and create key**.

The developer rewrites the ending as three lines:

1. Click **Create**.
2. If `delete:compliance_user_data` is selected, also click **Confirm and create key**.
3. Copy the secret, which is shown in full only once, into the secrets manager.